"Privacy policy commitments" is a section of the practice profile template in Anthropic's privacy-legal plugin (claude-for-legal repository). It holds what was extracted from the company's own privacy policy: the data categories it says it collects, the purposes it states, its retention commitments, the third-party disclosures it names, and the user rights it offers (access, delete, port, correct, etc.). The template tells the user, "If the policy changes, re-run setup or edit this section."